A reader of a swap curve report from the partner-built LSEG plugin in anthropics/financial-services sees the curve shape summary first, together with two key metrics, the 2s10s slope and the butterfly. Detailed tables come next, then a section of trade ideas. Across the report are the swap curve table with its government overlay, the curve metrics, the real rate decomposition and trade recommendations given with DV01-neutral ratios, DV01 being value change per basis point. This format is specified by the `/analyze-swap-curve` command.